The Usage and Cost Analytics API docs are the origin of the usage and cost report facts that `/claude-api cost-optimize` applies when it builds a token profile of a Claude API project. API reference pages linked from those docs carry the full parameter and response schemas. The docs are not among the pages required before savings are sized; the workflow fetches them when a user needs the full write-up or schemas.